**Q: Which CircleCI tools does Claude get for runs and workflows? Can it restart or stop things, or only look?**

The CircleCI connector for Claude lists seven tools for runs and workflows:

```
list_runs
get_run
list_run_workflows
get_workflow
list_workflow_jobs
cancel_workflow
rerun_workflow
```

Five of them carry `list_` or `get_` names: `list_runs`, `get_run`, `list_run_workflows`, `get_workflow` and `list_workflow_jobs`. The other two, `cancel_workflow` and `rerun_workflow`, are named for actions on a workflow, so the set covers stopping and restarting as well as looking. These tools belong to the CircleCI MCP Server, which CircleCI hosts remotely.